**Our tunnel's page shows "Beta token". Does that matter if all I want is to add one more MCP server?**

It does. **Beta token** on an existing tunnel's page in claude.ai marks it as a research preview tunnel. Two other signs identify the same thing: a **Beta** badge on the page, or the absence of a **Connect tokens** section. Any one of the three is enough. With a research preview tunnel, read the guidance on upgrading from research preview first, before you add the route to your tunnel stack or ask an Owner to add the custom connector in Claude Enterprise.